Two tools, `find_doctor` and `find_insurance_plan`, make up the tool list of a Claude marketplace plugin that helps people locate primary and specialist care in the United States. That plugin is Vital Care Finder, whose searches take a type of doctor or medical issue, a ZIP code or city and state, and optionally an insurance carrier or plan.